A systems administrator at a nonprofit plans to add an automated helper to the volunteers' Zoom chat. Because the helper will run on a back-end machine with no person signing in, he assumes he should pick the Zoom login type meant for one server talking to another.

That type is Server-to-Server OAuth, and the team-chat skill in the partner-built Zoom plugin, published in Anthropic's knowledge-work-plugins GitHub repository, lists it among common pitfalls. It warns that Server-to-Server OAuth is not a fit for Zoom Team Chat chatbot features.

For messages that appear as a bot, the skill points to the Chatbot API with client credentials. The typical "scope" there is `imchat:bot`, added by enabling the Chatbot feature on the app, and bot messages typically go to `POST /v2/im/chat/messages`.